The Custom UI example for the Zoom Meeting SDK on Windows, part of the Zoom plugin in Anthropic's knowledge-work-plugins repository, runs in a fixed order:

```
InitSDK (with ENABLE_CUSTOMIZED_UI_FLAG)
  -> AuthSDK (JWT)
    -> JoinMeeting
      -> OnConnecting: Create window + CustomUIMgr + VideoContainer
        -> OnInMeeting: Create video elements + subscribe to participants
          -> Message loop (window events + SDK callbacks)
            -> OnEnded: Destroy everything
```

Initialization, JWT authentication and joining come first. The window, Custom UI manager and video container are built while connecting, and video elements are added and subscribed to participants once the app is in the meeting. A message loop then handles window events and SDK callbacks until the meeting ends and everything is destroyed.